**Q: Are the lessons in AI Fluency for Scientists long lectures? I only have short gaps between experiments.**

No, they are short. Each lesson in AI Fluency for Scientists, a beta course on Claude Academy, takes between 2 and 7 minutes, which fits a short break at the bench. Most of the lessons are hands-on exercises that you carry out in Claude, so expect to spend much of the time trying things yourself. Lesson 31, for example, is listed at 5 minutes: you read a short account of a device Claude designed and then send Claude a design prompt of your own choosing. All 40 lessons together come to about 3 hours.